Imagine that every vehicle record needs a maker, and that the JSON from Claude structured outputs should stay a single level deep. In the Claude Java SDK, which derives JSON schemas from classes, the shared field goes in a parent class:

```java
static class Vehicle {
    public String maker;
}

static class Truck extends Vehicle {
    public String cargo;
}
```

Deriving the schema from `Truck` places `maker` and `cargo` in the same object, with no sub-object for `Vehicle`. The pattern behind this flat shape is inheritance. Composition, by contrast, produces nested JSON.